What should a screenwriting assistant do when its request to condense a drafting session comes back empty, and neither size nor a tool call is to blame? Its developer had been retrying in a tight loop.

The assistant uses `claude-opus-5-6` with on-demand compaction, a beta of the Claude API (header `compact-2026-09-04`) that summarizes a conversation when the application sends the `compaction` parameter. Two `stop_reason` values call for moving on. `"end_turn"` means the summarization call returned no text. `"refusal"` means the request was declined. For either one, the application continues the conversation without a summary and can compact later.

A refusal is possible because the summarization call runs under the same safeguards as every other request. After one, the response's `stop_details` identifies the policy category behind it.